An empty response or an HTTP/2 protocol error from a curl call to the Claude API can mean a whole JSON document landed in the `Authorization` header. The `ant` CLI emits that document when `ant auth print-credentials` is run flagless. Only the token belongs in the header:

```sh
-H "Authorization: Bearer $(ant auth print-credentials --access-token)"
```

With `--access-token`, the value comes from the named or active profile every time, even while `ANTHROPIC_API_KEY` is set.